**Watching host and path edits on a Claude Tag credential**

A monitor for edits to a Claude Tag credential needs two Activity Feed events. New `allowed_hosts` show up as `host_constraint` in the `updated_fields` of `ccr_agent_proxy_credential_updated`, where `display_name` and `auth` go by their own names. An edit that touches nothing but `path_prefixes` never triggers that event, so the monitor must also read `ccr_agent_proxy_rule_updated`. With a customer-managed encryption key, or a failed check for one, expect `updated_fields` to be blank. Claude Tag's API is a beta offered only to Claude Enterprise organizations.